**Dividing the Excel and Word work in an initiation report**

Pulling numbers out of Excel (tables from the Task 2 model, the valuation tabs from Task 3, historical financials from Task 1) is assigned to Claude's XLSX skill. Building the Word document falls to the DOCX skill, which turns the Task 1 markdown into Word format, places the chart images from Task 4, makes tables, adds hyperlinks, and formats text, headers, footers and page numbers. Claude is instructed to do this programmatically and not to copy/paste by hand or merely describe the steps. Anthropic's initiating-coverage skill, in anthropics/financial-services, calls this Critical Principle 2 of its Task 5 reference.